**Stopping Claude Code from underlining a word you use**

If spell checking in Claude Code keeps flagging a word you consider correct, the verdict comes from aspell, hunspell, or ispell, whichever is running, since there's no built-in Claude Code word list to edit. Underlines for that word continue until Claude Code is restarted, even after you've made the fix. The fix itself is adding the word to the checker's personal dictionary, using the steps in the checker's documentation.